Months ago a warehouse supervisor published a shift-planning plugin to her company's Claude organization. The process it supports has been retired, and the Owner, Kenji, is hunting for a separate list of staff-made plugins so he can take it down.

He doesn't need a separate list. On Claude Team and Enterprise plans, a plugin that a member published appears on the **Inventory** tab of **Plugins & skills** in **Organization settings**, alongside the organization's other plugins. In the layout with a **Library** group, the **Plugins** page lists what the **Inventory** tab lists.

Kenji has two options there. He can set the plugin's availability, for example to **Not available** so it is hidden from members, or to **Available to install** if some people still want it. Or he can delete it from the plugin's menu.